The Intercom MCP Server has four example uses in its Claude marketplace listing. Teams can use the Intercom customer data that it makes available to AI tools for spotting bugs, shaping the product roadmap, refining messaging and preparing for QBRs (quarterly business reviews). These examples illustrate the listing's claim that teams other than support can put the data to work.